**Inspecting Agent SDK telemetry on your own machine**

To look at telemetry from a Claude Agent SDK application locally, run an OpenTelemetry Collector on your machine, keep the exporters set to `otlp`, and set `OTEL_EXPORTER_OTLP_ENDPOINT` to that collector. Printing telemetry to standard output is the wrong route, since that stream is the channel the SDK uses for its messages. That is why the exporter value `console`, which writes to standard output, should not be used with the SDK.